An IT contractor connecting a law office's OneLogin account to Claude has pasted in all the URLs. Two choices remain, one about which side starts the sign-in and one about how the person is identified, and he is tempted to leave both as he found them.

Both have required values for OneLogin single sign-on (SSO) with Claude. While configuring SAML settings in the Claude app, built from "SAML Custom Connector (Advanced)", he sets:

| Setting | Value |
|---|---|
| SAML initiator | Service Provider |
| SAML nameID format | Email |

He sets these in the same step where he enters the Audience (EntityID), ACS (Consumer) URL and ACS URL Validator from the WorkOS setup flow in the Claude organization's settings. The two values are identical for Team plans, Enterprise plans and Console organizations with a parent organization.